Claude Sonnet 4's long context of up to 1 million tokens was offered in public beta in three places: natively on the Claude Developer Platform, in Amazon Bedrock, and on Google Cloud's Vertex AI. Anthropic first announced the feature on August 12, 2025. An update to that announcement, dated August 26, 2025, reported that it was now available on Vertex AI.